To make single sign-on (SSO) mandatory in an app that members reach with their Claude accounts, an organization on a Claude Team or Enterprise plan goes to the admin settings of that app. Logging in to Claude itself still runs through SSO wherever the organization requires it. This is how SSO works alongside signing in to other apps with Claude, a feature in beta.